For a stargazing app, an agent reads forecasts from one weather site and runs shell scripts to draw sky charts. The developer limited page fetching to that site and considers the agent fenced in.

Only one route is fenced. In Claude Managed Agents (beta), a domain list on the `web_fetch` tool, such as `allowed_domains`, governs that tool and does not limit `bash`. The `bash` tool runs any command, including requests to whichever hosts the environment allows.

Limit the network as well: set the environment's `networking.type` to `limited` and put only the hosts the agent needs in `allowed_hosts`. In a `limited` environment, `allowed_hosts` also limits the web tools, so the weather site must be listed there, which opens that host to code in the sandbox too. If the agent doesn't need shell commands at all, leave `bash` disabled.